The headline metric of an eval report in the `/claude-api build-eval` workflow is the one tracked by the Summary tab, the lite report, the trajectory file and `--verify`. It is chosen by position under `metrics` in `.claude/hillclimb/<flow>/_state.json`: the first entry with `kind: "binary"` wins, and if none exists, the first entry is used. A developer evaluating a Claude app should list the metric they care about most at the top, ahead of any constant format check.